Quarter end has arrived, and a fund accountant must combine the books of several related entities into a spreadsheet for her controller. This time the controller wants only the balance sheet, though at year end he will want everything. The carta-consolidating-financial-reports skill, included in the Carta Investors plugin on the Claude marketplace, builds multi-entity consolidating financial reports in Excel. It covers three reports: a consolidating P&L (profit and loss, also called the income statement), a consolidating balance sheet and a consolidating trial balance. The skill can build one of them or all three. The accountant can therefore ask for the consolidating balance sheet alone this quarter, and request the P&L, balance sheet and trial balance together when the year closes.